In-house counsel at a distributor needs to write to a supplier that breached a deal and insist on payment. The same morning, a letter arrives from a customer's lawyer making claims against the company.

Anthropic's Claude for Legal repository has three demand-letter agents in its `litigation-legal` plugin:

```
/litigation-legal:demand-intake
/litigation-legal:demand-draft
/litigation-legal:demand-received
```

Demand Intake gathers context before drafting: parties, facts, basis, leverage and privilege. Demand Letter Drafter then drafts the demand with awareness of FRE 408 (Federal Rule of Evidence 408) and a send gate. Those two serve the supplier letter. Demand Received Triage serves the incoming letter, triaging it with options, a portfolio cross-check and a handoff. All three produce drafts for attorney review, and counsel takes professional responsibility for what is sent.